**`"stop_reason": "tool_use"` at the start of a bug fix**

`"stop_reason": "tool_use"` closes the first response in a sample exchange where `claude-opus-5-6` is given the text editor tool (`text_editor_20250728`) through the Messages API and is told that `primes.py` has a syntax error. That response requests a read:

```json
{
  "type": "tool_use",
  "id": "toolu_01AbCdEfGhIjKlMnOpQrStU",
  "name": "str_replace_based_edit_tool",
  "input": {"command": "view", "path": "primes.py"}
}
```

The application then has to read the file and send its contents back. The `str_replace` fix follows only after that step.